At a company that sells scheduling software to dental clinics, a platform engineer wants to connect the firm's Google Cloud bucket to a Claude workspace from a script instead of clicking through screens. Her first question is which credential the script needs.

The feature is customer-owned storage, part of Enterprise Frontier Safeguards (EFS), which is in beta on Claude Platform. It keeps a workspace's Sealed Safety Data in a bucket in your own cloud account, and the Admin API registers and activates a Google Cloud Storage bucket for it.

Two conditions apply to every one of those Admin API requests. The credential is an access token with the `org:admin` scope, and the account behind that token has the admin role. The engineer checks both before running anything. She also plans to fetch a replacement when a request returns 401, since the token is short-lived.